Searching the container list for a stuck session turns up nothing when all 10 workers of the development Compose stack for self-hosted Claude Managed Agents are in use. That session has not been given a sandbox container, so only the sessions standing in its way are visible. To release workers, get the IDs of those other sessions from the containers' `cma-server.session` label:

```bash
docker ps --filter label=cma-server.sandbox --format '{{.Label "cma-server.session"}}'
```

Then, for every listed ID that you have no further use for, run `ant beta:sessions archive --session-id <session-id>`.